Waiting for a decision and needing to apply are different situations, and each has its own label when you try to get Enterprise Frontier Safeguards (EFS), in beta on Claude Platform. Sign in to the Verification Portal and read the EFS card. A company that still has to send an application sees **Apply**. A company whose application is already in, and which now waits for the outcome, sees **View**.